Cost per ticket on Claude Opus 5 dropped in Anthropic's support-desk evaluation when certain leftover lines came out of the prompt. Of two phrases removed, "verify twice" produced the larger saving, with "be maximally thorough" close behind. Both belong to the class of over-obeyed legacy instructions: text that the newer model takes too literally, and whose price is paid in money.